Getting claude-opus-5-6 to work on a file from Python takes one Messages API call with four arguments: `model`, `max_tokens`, `messages` and `tools`. The user's question about the file goes in `messages`. The single entry in `tools` is what makes viewing and editing available, and it is the definition of the text editor tool. Its `max_characters` key is optional and needs version `text_editor_20250728` or later.

```python
client = anthropic.Anthropic()

response = client.messages.create(
    model="claude-opus-5-6",
    max_tokens=1024,
    messages=[
        {"role": "user", "content": "Please check primes.py for a syntax error and fix it."}
    ],
    tools=[
        {
            "type": "text_editor_20250728",
            "name": "str_replace_based_edit_tool",
            "max_characters": 10000,
        }
    ],
)
```